The default truncation in Compliance API session transcripts is 10,000 bytes, applied separately to every tool input and to every text entry within a tool result. It is identical for local and remote sessions of Claude Enterprise organizations, and up to about 1 MiB can be obtained on request. OpenTelemetry logging for Cowork and Claude Code offers less here: truncated summaries of tool inputs, plus result metadata like size and success. Claude Code is the exception on results, since an optional, size-capped setting lets it capture their content.